`eager_input_streaming` need not appear in a Claude API tool definition at all. When it is absent, the tool uses standard buffered streaming: the API holds each parameter value, validates it, and only then streams it back. One case differs. If the request carries the `fine-grained-tool-streaming-2025-05-14` beta header, tools without the field get fine-grained tool streaming instead, meaning their input is sent as generated, with no buffering or validation.